**Perplexity's answer engine and the platform beneath it**

Perplexity, founded in 2022, is a conversational answer engine. It combines large language models (LLMs) with information on the internet so that a user who asks a question gets a comprehensive, contextually relevant answer. Each response carries citations, which let the user verify that the sourcing behind the answer is factual.

The service runs on Amazon Web Services (AWS), which Perplexity relies on at two levels. At the foundational level, AWS provides core cloud services such as databases and container services. At the AI level, Amazon Bedrock provides the infrastructure for AI development.

Amazon Bedrock was also how Claude, Anthropic's model family, reached Perplexity's users. Anthropic's customer story about Perplexity reported that the company used Bedrock to serve Claude models on both the free version and the paid version of its search engine. Claude models ran alongside LLMs that Perplexity had developed internally.

The same customer story named three Claude models in this arrangement: Claude 3.5 Sonnet, Claude 3 Opus and Claude 3 Haiku. Perplexity used the three to optimize cost, performance and accuracy for its free users and its paid users alike. According to Anthropic's account, the capabilities of these models allowed the Perplexity team to add new features and functionality to the platform without compromising on cost.